`POST /v1/agents/{id}/pause` on a self-hosted Claude Managed Agents server ends the sandboxes of the agent's sessions, and idle sessions are included. What happens to a session's files then depends on whether the session has a `/workspace` volume. A session without one loses its files together with its sandbox. Unpausing the agent later doesn't bring back processes, logs, or any files that were outside a `/workspace` volume. The SDK and the `ant` CLI have no method for pausing, so the pause is sent as an HTTP request.